**Starting a test script after each write without waiting**

Suppose a test script should start each time Claude calls the `Write` tool in Claude Code, and Claude shouldn't pause for it. Three settings produce that result: the `PostToolUse` event, a matcher of `Write`, and a command handler flagged to run in the background. The combination is an async hook, and Claude moves on at once as the script runs:

```json
{"hooks": {"PostToolUse": [{"matcher": "Write", "hooks": [{"type": "command", "command": "/path/to/run-tests.sh", "async": true}]}]}}
```